Two candidates have made the shortlist for a morning baker's job, and the bakery's owner asks Claude to find an interview time next week. She wants a time that she can offer without checking her calendar again.

The chain-seams guide in Anthropic's Small Business plugin sets the procedure: "Never propose or book a time on a suggestion tool's answer alone." A suggestion tool is one that returns available times, and the guide reports that one of them, `suggest_time`, can call a day available when it holds a real conflict. Trusting it could put the interview on top of an existing meeting.

The guide gives Claude three steps in order. Claude reads the actual events for the candidate day, confirms that the window is clear, and only then puts the time in front of the owner.